An online shop generates product descriptions in bulk. Its requests never mentioned reasoning, and on Claude Opus 4.8 the model wrote straight away. After an upgrade to Claude Opus 5, the developer notices the model is thinking first, although the request body is otherwise untouched. This is expected. In the Claude Messages API, thinking is on by default for Claude Opus 5: a request with no `"thinking"` field runs adaptive thinking, exactly as if it had sent `"thinking": {"type": "adaptive"}`. Opus 4.8 and Opus 4.7 treat the missing field the opposite way, as no thinking. The shop can keep the new default by changing nothing. To get the old behavior on Claude Opus 5, it sends `"thinking": {"type": "disabled"}`, which that model accepts only when effort (`output_config.effort`) is `high` or lower.